**No MCP server address to enter for Linear in Claude Tag**

Wen, a platform engineer, has been asked to let Claude open Linear tickets from the team's channels. She spends a while hunting for an MCP server address to paste somewhere. A colleague then suggests reusing the Linear link that he set up for himself on claude.ai.

Neither idea describes Claude Tag's Linear connector. It calls Linear's HTTP API. It isn't an MCP server, and it isn't a member's personal claude.ai connector. What Wen needs is a Linear personal API key, created from a dedicated Linear seat for Claude. She enters it in the connect form under **Organization settings > Claude Tag > Claude's connectors**, where **Allowed websites** is preset to `api.linear.app`. She should also pair the connector with the Linear plugin from Anthropic's plugin marketplace, so that Claude knows how to call the API.